# How to Become a Member of the MCP Project

Member is the role for established, active contributors on the Contributor Ladder of the Model Context Protocol (MCP) project. These steps lead to it.

1. **Contribute several times.** At least one of your contributions must be a merged pull request or an accepted contribution. The kind of work is up to you, because code, specification text, documentation, triage, security work, community work and moderation all count equally toward every role, Member included.

2. **Stay engaged for at least 2-3 months.** The project looks for ongoing participation over that period, and one-off contributions do not satisfy the requirement.

3. **Enable two-factor authentication on GitHub.** It is a listed requirement for the role.

4. **Find sponsorship by one of two routes.** The first route is two sponsors who are Members or Maintainers and who come from different organizations. The second is a single sponsor who is a Core Maintainer or a Lead Maintainer, the project's technical leadership role and its founding role respectively.

5. **Wait out the objection window.** Approval works by no-objection: your nomination must draw no objection from existing Members within 7 days.

Treat the 2-3 months as a floor. Every timeline on the MCP ladder is a minimum and advancement is discretionary, so reaching the end of the third month does not by itself make you a Member. An exception is possible only with Core Maintainer approval accompanied by a written rationale.